**Questions and answers: how `/chronology` handles model knowledge**

*What is the skill?* `/chronology` belongs to the litigation-legal plugin in Anthropic's GitHub repository anthropics/claude-for-legal. It builds a timeline of a legal matter from documents and sets limits on content that comes from the model's own knowledge.

*May Claude fill a factual gap from memory?* Not without asking. Under the "no silent supplement" rule, thin coverage (fewer documents than expected, a custodian mailbox that can't be accessed, a production that hasn't landed) means reporting what was found and stopping. Model knowledge, web search and public record search all wait for the user's choice, because accepting lower-confidence sources is a lawyer's decision and not the skill's.

*Does legal analysis need provenance too?* Yes. The skill treats the Gaps section, Key events section and Theory tie lines, plus any statute of limitations, tolling event, filing deadline, discovery cutoff or privilege determination, as analysis written from model knowledge unless sourced. Its test is whether a statement asserts something about the law as opposed to what a document says. Even a "key event" line describing a fact's legal significance needs a tag.

*Which tags apply to a deadline or legal conclusion?* There are four possibilities: `[computed from: <rule cited with tag>]`, `[model knowledge — verify]`, `[user provided]`, or a research-connector tag if the material was retrieved in the session. A limitations window left untagged defaults to `[model knowledge — verify]`.

*What if no research connector is reachable?* When Claude is computing deadlines or citing rules in that situation, the skill directs it to say so in the **Sources:** line of the reviewer note, defined under `## Outputs` in the plugin's CLAUDE.md, and not to emit a standalone banner.